**Subtext must record only a sample of sessions to keep costs down, right?**

No. The Claude marketplace listing for Subtext, a session replay product built for agents, says you can capture every session without sampling, meaning that recording isn't limited to a subset of visits. The stated purpose is that you never miss a critical user experience or bug report. Capturing everything doesn't mean that everything gets reviewed: according to the listing, agents review the sessions that matter most. Subtext presents this arrangement as cost-effective, which is the vendor's own description of its product.